**Removal of GitHub file copies from Claude Desktop projects**

Repository file copies in a project (Claude Desktop 20.12914.0 or later, third-party inference, local GitHub connector) are removed if the user's account can no longer open the repository, the user disconnects GitHub, or the admin blocks `get_file_contents`. Removal happens the next time the user opens the project's page or Claude works in the project. Edited copies stay. All copies stay while the GitHub sign-in is expired or revoked, GitHub can't be reached, or the GitHub IP allow list refuses the device, even if the user lost repository access. Deleting the project deletes the copies.